An engineering lead at a market research firm is reviewing a Python service that lets Claude, on Google Cloud's Vertex AI, look things up online. His worry is a broad question from an analyst: one lookup could lead to another, then another, and he wants a ceiling on that before launch.

The ceiling is the `max_uses` field in the schema of Claude's built-in web search tool. It limits how many searches Claude can perform. The limit matters because Claude might run follow-up searches based on its initial results, and `max_uses` prevents excessive API calls when that happens.

```python
web_search_schema = {
    "type": "web_search_20250305",
    "name": "web_search",
    "max_uses": 5
}
```

With this schema in the tools list, Claude has room for follow-up searches but is limited to five.